**Q: Our customer's profile shows `active` for Enterprise Frontier Safeguards, so all of the program's features are switched on for them now, right?**

No. In the beta User Profiles API, the `status` field of `BetaUserProfileEfsProgram` is Anthropic's decision on the entity that the user profile represents, and `active` does not mean that any one feature is approved. To learn about a feature such as `cmek` (customer-managed encryption keys), read that feature in the object's `features` map. The status has three values. It is `pending` while Anthropic's decision is awaited, `active` once Anthropic has approved the entity for Enterprise Frontier Safeguards, and `rejected` once Anthropic has declined or has removed the entity from the program.